Assembled, the company behind the support product Assembled Assist, selected Claude for its superior reasoning, reliability and natural conversational tone, according to Anthropic's case study. After Assembled moved to Claude during a competitor outage, co-founder John Wang said: "Claude performed so well that we're reevaluating our entire model infrastructure. The reasoning capabilities are significantly better, and the conversational tone feels much more natural even out of the box."